**Anthropic's overengineering prompt: when to use it and its core standard**

The sample prompt to minimize overengineering is specific guidance for Claude Opus 4.5 and Claude Opus 4.6, which tend to create extra files, add unnecessary abstractions, or build in flexibility that wasn't requested. Add it if you see that behavior and don't want it. Two sentences, taken from different parts of the prompt, carry its standard:

```text
Only make changes that are directly requested or clearly
necessary.
```

```text
The right amount of
complexity is the minimum needed for the current task.
```